**Usage credits and Mythos for Pro subscribers**

A Pro plan subscriber without usage credits cannot use the Mythos models, even after approval for Anthropic's Cyber Verification Program, because credits are the only route to them on that plan. As for usage limits in general, no separate rule set exists for these models. Whatever usage rules govern Claude Fable models also govern Claude Mythos models.